**`mcp__github__.*` on a Claude Code `PreToolUse` hook**

The matcher `mcp__github__.*` on a `PreToolUse` hook selects all tools from an MCP server named `github` in Claude Code. This hook extracts `tool_name` from its JSON input with `jq` and writes a message to stderr. Using stderr keeps stdout clean for JSON output and sends the message to the debug log.

```json
{
  "hooks": {
    "PreToolUse": [
      {
        "matcher": "mcp__github__.*",
        "hooks": [
          {
            "type": "command",
            "command": "echo \"GitHub tool called: $(jq -r '.tool_name')\" >&2"
          }
        ]
      }
    ]
  }
}
```